Marketing analyst Omar asks Claude Code the same kind of question every week: pull figures from BigQuery, explain the trend, and suggest what to examine next. He retypes his SQL preferences each time, and the query output crowds his main conversation.

A domain-specific subagent, which works in its own context and returns only a summary, suits this job. The example `data-scientist` subagent covers SQL queries, BigQuery operations, and data insights:

```yaml
---
name: data-scientist
description: Data analysis expert for SQL queries, BigQuery operations, and data insights. Use proactively for data analysis tasks and queries.
tools: Bash, Read, Write
model: sonnet
---
```

It has three tools, Bash, Read, and Write, and it explicitly sets `model: sonnet` for more capable analysis. Its instructions tell it to write efficient SQL, use the `bq` command line tools when appropriate, document assumptions, highlight key findings, and suggest next steps based on the data.